**Go SDK: which field filters on chat and session tags?**

Use `Tags`, and nest each key with its values under `ClaudeApps`. In the Claude usage and cost analytics API (beta, header `analytics-usage-cost-2026-08-24`), the parameter is `tags` and the nested name is `claude_apps`. C# spells them `Tags` and `ClaudeApps` as Go does, Java and PHP use `claudeApps` for the nested name, and the `ant` CLI takes `--tags`. In JSON, the filter looks like this:

```json
{"claude_apps": {"cost_code": ["CC-4410"]}}
```

The SDK and the CLI encode keys and values for you, so don't URL-encode them yourself. They still place the filter in the URL, which means its keys and values can appear in request logs.